# Video and screen share subscription compared in the Zoom Video SDK for Windows

The Zoom plugin, a partner-built Claude plugin for planning, building and debugging Zoom integrations, lives in Anthropic's knowledge-work-plugins GitHub repository. Its Windows guide to screen share subscription offers C++ code for two approaches, the Canvas API and the Raw Data Pipe, and opens by stating that subscribing to a share is "fundamentally different" from subscribing to video.

| Aspect | Video | Screen share |
|---|---|---|
| Streams per user | One | Several possible (multi-share) |
| How it is accessed | `user->GetVideoCanvas()` | `IZoomVideoSDKShareAction*` from the callback |
| When to subscribe | `onUserVideoStatusChanged` | `onUserShareStatusChanged` |
| Key object | `IZoomVideoSDKUser*` | `IZoomVideoSDKShareAction*` |

The first row is what the guide calls the critical difference. A participant sends a single video stream, and the user object is the way into it. That same participant can hold several active share actions at once, for example a screen and a whiteboard. Each `IZoomVideoSDKShareAction` handed to the callback stands for one specific share stream.

Code that asks the user object for a share canvas, mirroring the video pattern, is listed in the guide as a common mistake:

```cpp
// WRONG - This won't work for remote screen shares!
IZoomVideoSDKUser* sharingUser = ...;
IZoomVideoSDKCanvas* shareCanvas = sharingUser->GetShareCanvas();
shareCanvas->subscribeWithView(hwnd, aspect);  // May fail or show nothing!
```

`GetShareCanvas()` on the user does not reach the active share stream, so for a remote share the subscription may fail or display nothing. The guide says the `IZoomVideoSDKShareAction*` supplied in the callback must be used.